**`spend_summary` in a spend limit increase request**

`spend_summary` is a field of the Claude API's `spend_limit_increase_request` object, and it can be null. It holds a per-member effective-limit report row, the kind returned by `GET /spend_limits/effective`. The row's `amount` is the effective limit in the minor unit of `currency` (cents for USD). An `amount` of `null` means no limit applies for this row's `period`. Each period resolves independently, however, so another period may still cap the member.